`authorization_basis` is an optional, nullable object that describes how the actor was authorized to act on a Claude Code agent proxy credential. It is defined on all four credential activities in the Compliance API feed: `ccr_agent_proxy_credential_created`, `ccr_agent_proxy_credential_deleted`, `ccr_agent_proxy_credential_rotated` and `ccr_agent_proxy_credential_updated`. On the created activity, it is absent for system-initiated operations and for credentials created via a provisioning link. On the rotated activity, it is absent for automatic rotations that the system, rather than a user, initiated.